A small team at a payments firm spends its mornings confirming who new business customers are, working out whether two similar company names refer to the same entity, and sorting through a queue of flags. Tobias, who leads the team, is asking whether one Claude plugin covers all of this work.

Dun & Bradstreet's listing for D&B Risk Analytics, a plugin in the Claude marketplace, names each of these jobs. According to Dun & Bradstreet, the plugin lets teams execute risk workflows such as KYC/KYB (know your customer and know your business checks), entity resolution, screening and alert triage, "and more." The listing says these workflows use relationship-aware business context from the D&B Commercial Graph™. For Tobias, identity checks fall under KYC/KYB, matching similar names under entity resolution, and the queue under alert triage.